Halfway through a return request, a shopper at an online camera store leaves the chat to find her order number on the account page. When she reopens the chat, the Claude support agent greets her as a stranger, and she has to describe the scratched lens a second time.

The missing piece is context retention in the store's HTTP service, the API wrapper around the chatbot code that can be built with Flask or FastAPI. Context retention means maintaining the context when a user navigates away and returns, and it is important for continuity in conversations. The developer makes the service keep the shopper's conversation so that it resumes where it stopped. If the chatbot streams its answers, a related step applies: implement a mechanism that saves the full response, so the shopper can still view it after leaving the page and coming back.